**Q: I'm new to product work. What is a daily stand-up actually for, and what am I supposed to say when it's my turn?**

The stakeholder-update skill in Anthropic's product-management plugin gives the stand-up, which it also calls a daily sync, three purposes: surfacing blockers, coordinating work, and maintaining momentum. Its format has every person share three things. First comes what they accomplished since the last sync, then what they are working on next, and finally what is blocking them. When your turn comes, those three items are the whole report. Of the three, the skill treats blockers as the highest-value part of the meeting.